**Q: We're on Google Cloud, the Google managed flavor. Our Go service changes the output cap between resume calls, and we're seeing extra cache writes. Related?**

It could be. On Claude Models on Google Cloud (Google managed), two things can cause another prompt cache write with Resumable Messages, the beta feature for continuing a paused turn: the order of a request's JSON fields, and a change to `max_tokens`.

The name of that setting varies by SDK language:

| Language | Name |
|---|---|
| PHP | `maxTokens` |
| Java | `.maxTokens()` |
| C# and Go | `MaxTokens` |

In your Go service, look at where `MaxTokens` changes between requests of the turn. Check the JSON field order of your requests too, since that is a separate possible cause on this platform.